**Can you give me the situations where Claude usage has no key ID? I'm writing the footnote for a Claude Console per-key report.**

The beta Usage and Cost Analytics API sets `api_key_id` to `null` in these cases:

- The request came from the Claude Console.
- The request used a Workload Identity Federation token.
- A member used Claude Code after a sign-in without an API key.
- Token usage from a Claude Managed Agents session was attributed to an Anthropic-managed service account (`svac_...`), which happens for some sessions.

If your report filters with `api_key_ids[]` and should include this keyless usage, add an empty entry beside the real key IDs:

```text
api_key_ids[]=apikey_01Rj2N8SVvo6BePZj99NhmiT&api_key_ids[]=
```